Code that sets `model` to `claude-mythos-preview` in a Claude API request with tools should be able to handle more than one tool call per response. The same holds for `claude-mythos-5`, `claude-mythos-5-1` and `claude-mythos-5-2`, and for the Fable IDs `claude-fable-5`, `claude-fable-5-1` and `claude-fable-5-2`. Each of these seven models is supported for parallel tool use, which is the name of that behavior.